To find a tracked insertion in a Word document's XML, look for a `<w:ins>` tag; a tracked deletion uses `<w:del>`. Embedded images and media files are stored under `word/media/`, the main contents are in `word/document.xml`, and the comments that document.xml references are in `word/comments.xml`. All of these parts live inside what is essentially a ZIP archive of XML files and other resources, which is how Claude's docx skill, shown in Anthropic's guide "How to create Skills," characterizes a .docx file.